An insurance claims startup is preparing an internal review before shipping a document assistant. The engineering lead has been granted access to Claude Mythos 5.1 (`claude-mythos-5-1`) and also runs Claude Fable 5.1, and she has spent an afternoon hunting for two separate write-ups of how Anthropic tested each model for safety and decided how to release it.

One document answers for both. Anthropic published a single system card for Claude Fable 5.1 and Claude Mythos 5.1, and it covers the safety evaluations and deployment decisions for the pair:

https://www.anthropic.com/claude-fable-5-1-mythos-5-1-system-card

Claude Mythos 5.1 is the same model as Claude Fable 5.1, with identical specifications and pricing. The difference is access: Claude Mythos 5.1 is available only to organizations verified through Anthropic's verification programs, such as the Cyber Verification Program. She can cite that one link for either model.